**Q: What should I look for when editing the prose of an Agent Skill, apart from length?**

Check four qualities in the instructions you give Claude:

* **No time-sensitive information.** Leave it out, or confine it to an "old patterns" section if it has to stay.
* **Consistent terminology.** Use the same term for the same thing throughout. If you start with "form field," keep saying "form field."
* **Concrete examples.** Show an actual case, such as the command `python scripts/fill_form.py input.pdf fields.json output.pdf`, in place of an abstract remark about running a script.
* **Clear workflow steps.** Lay out each workflow so that the individual steps are plain, for example as a numbered list.

All four are items to verify before sharing the Skill.